**I assumed the 1Password Developer Tools plugin for Claude is one single piece that runs entirely in the cloud. Is that right?**

No, on both counts. The Claude marketplace listing for 1Password Developer Tools shows two included components, and one of them runs locally. The first, named `1password`, is marked as running on the user's computer. The second, named `1password-environments`, manages secrets in 1Password Developer Environments, which are what the plugin uses to keep secrets, API keys and tokens out of committed .env files. Anyone adding the plugin gets both pieces: the locally running `1password` component and the secret-managing `1password-environments` component.